# Code review: archiving a Managed Agents session on Claude Platform on AWS

A teammate submitted this bash command for the Managed Agents beta Archive Session endpoint, meant to run against Claude Platform on AWS:

```bash
curl https://api.anthropic.com/v1/sessions/$SESSION_ID/archive \
    -X POST \
    -H "Authorization: Bearer $ANTHROPIC_API_KEY"
```

**What is right.** The method and path match the endpoint, `POST /v1/sessions/{session_id}/archive`, with the string `session_id` placed in the URL.

**Host.** `api.anthropic.com` is the Claude API. Claude Platform on AWS uses `aws-external-anthropic.$AWS_REGION.api.aws`.

**Authentication.** The AWS reference request is signed with `--aws-sigv4` and `--user` rather than carrying an Anthropic API key, and it passes the session token in `x-amz-security-token`.

**Headers.** The endpoint lists three headers, each marked optional: `anthropic-version` (a string), `anthropic-beta` (an array of AnthropicBeta values) and `anthropic-workspace-id` (a string). The submitted command sends none of them, while the AWS reference request sends all three. Following the reference request keeps the version, the beta and the workspace explicit.

**Suggested revision:**

```bash
curl https://aws-external-anthropic.$AWS_REGION.api.aws/v1/sessions/$SESSION_ID/archive \
    -X POST \
    -H 'anthropic-version: 2026-10-21' \
    -H 'anthropic-beta: managed-agents-2026-04-01' \
    --aws-sigv4 "aws:amz:$AWS_REGION:aws-external-anthropic" \
    --user "$AWS_ACCESS_KEY_ID:$AWS_SECRET_ACCESS_KEY" \
    -H "x-amz-security-token: $AWS_SESSION_TOKEN" \
    -H "anthropic-workspace-id: $ANTHROPIC_AWS_WORKSPACE_ID"
```

Note that `$AWS_REGION` is used twice, once in the hostname and once in the signing string.